The marketing lead at a language-tutoring startup wants a firm date for announcing that the company's tool works with Claude, and she asks her developer how many days Anthropic's check will take.

He can't promise a number. Submissions to the Connectors Directory, which lists remote MCP servers and MCP Apps as connectors, are scanned automatically for policy compliance and by default approved as Community connectors. Some submissions also get a review from a person, and the time those reviews take varies with queue volume, meaning how many submissions are waiting.

The practical approach is to submit early, follow the status and any reviewer feedback in the developer portal at claude.ai/directory/manage, and set the announcement date after approval. He then still has to select **Publish** on the connector's page before it is listed.